`Error loading shared library` in Claude Code points to the wrong binary variant for the system. `Illegal instruction` indicates an architecture or CPU instruction set mismatch. In WSL, `cannot execute binary file: Exec format error` traces to a WSL1 native-binary regression. On macOS, `dyld: Symbol not found`, `dyld: cannot load` and `Abort trap` all point to binary incompatibility.